**Where skill-creator's post-hoc analyzer puts its output**

To read what the post-hoc analyzer concluded about a winning and a losing skill, look in the grading directory. The skill-creator plugin, published in anthropics/claude-plugins-official, keeps two kinds of results there. The blind comparator's verdict on outputs A and B is stored as `comparison-N.json`, while the analyzer's output has a fixed name with no number in it:

```
<grading-dir>/comparison-N.json
<grading-dir>/analysis.json
```

The second path, `<grading-dir>/analysis.json`, is the one that holds the post-hoc analyzer's output.